**Q: I've got my widget HTML as a string. How does the MCP server actually serve it?**

In the example from the `build-mcp-app` skill's widget-templates reference (`mcp-server-dev` plugin, anthropics/claude-plugins-official), the server registers the HTML as a resource. It imports `registerAppResource` and `RESOURCE_MIME_TYPE` from `@modelcontextprotocol/ext-apps/server`. The call takes the server, a name, a `ui://` URI, an empty object, and an async function that returns the contents. In this picker example, `pickerHtml` is the widget's HTML with the ext-apps bundle already inlined, and the same URI appears both in the registration and in the returned contents:

```typescript
import { registerAppResource, RESOURCE_MIME_TYPE } from "@modelcontextprotocol/ext-apps/server";

registerAppResource(server, "Picker", "ui://widgets/picker.html", {},
  async () => ({
    contents: [{ uri: "ui://widgets/picker.html", mimeType: RESOURCE_MIME_TYPE, text: pickerHtml }],
  }),
);
```